**I listed our org's invites expecting only the ones still waiting for a reply, but old accepted ones are in there too. How do I narrow it down?**

Add the `statuses[]` query parameter. When you omit it, List Invites (`GET /v1/organizations/invites`, in the Claude API's beta organization API) returns `pending`, `accepted` and `expired` invites alike, which is what you saw. Those three are also the values the filter accepts. For outstanding invites only:

```
GET /v1/organizations/invites?statuses[]=pending
```

The parameter is repeatable and its values are OR'ed together, so `statuses[]=pending&statuses[]=expired` returns invites that have either status.